Priya runs IT for an engineering firm whose data scientists need a larger model list in Claude Desktop than the rest of the staff. She has been keeping a spreadsheet of names and dreads turning it into per-person settings.

A bootstrap server fits: an HTTPS endpoint her organization hosts, which authenticates each user against the identity provider and returns that user's Claude Desktop configuration as JSON. The common pattern is one profile per directory group or app role. On Microsoft Entra ID, Priya defines an app role on the registration, such as `cowork-power-user`, and assigns it to the data science group through **Enterprise applications → Users and groups**. Her server then selects the profile from the token's `roles` claim. With Okta, the equivalent is a `groups` claim on a custom authorization server, matched on `payload.groups`.